An alpha of 0.05, two-sided unless the protocol specifies otherwise, and 95% confidence intervals for treatment effects are the default inferential settings in protocols drafted with Anthropic's clinical-trial-protocol skill (anthropics/healthcare). Categorical data appear as counts with percentages, n (%), while continuous data get mean ± standard deviation, median, range or interquartile range, minimum and maximum. These conventions belong to subsection 9.4.1, General Approach, which opens the roughly 400-line Section 9.4, Statistical Analyses. Step 4 of the skill requires every subsection through 9.4.9.